**The `user-profiles-billing-2026-10-01` beta header**

`user-profiles-billing-2026-10-01` is the beta header for linked billing in Claude Platform OAuth, a feature available in beta on the Claude API. Not every request needs it: only those that send `billing_policy` must include the header. Claude Platform OAuth is a Beta Service, meaning prerelease software. Anthropic can change its endpoints, parameters and behavior during the beta, and it might not be suitable for production use.